Timeliness, trust and cost each get an eval task in Anthropic's StockPilot workshop on decomposing an inventory agent. To see whether a top-seller stockout is caught in time, the suite runs a daily low-stock sweep, known as F1. The question of whether a buyer can trust a recommendation falls to the promo reorder with forecast, or F2. What 10 routine alerts cost is measured by batch low-stock alerts, task F3. These three make up the F-series among the workshop's 12 tasks.